**How Claude Tag resolves competing edits to a setting**

Claude Tag, which puts Claude to work as a teammate in Slack, accepts settings changes from the Claude Tag API (beta, Claude Enterprise only), from claude.ai, and from Slack. None of the three outranks the others. When one setting is edited from more than one of them, timing decides, and the later change wins. An API request replaces an earlier edit made in Slack, and an edit in claude.ai replaces an earlier API request.